# Zoom report scopes always carry a suffix

Someone choosing OAuth scopes for Zoom Meeting report endpoints will find no unsuffixed option in the Zoom plugin's granular scopes reference. That file, `granular-scopes.md`, belongs to the partner-built Zoom plugin for Claude in the anthropics/knowledge-work-plugins repository. Unlike poll scopes such as `meeting:read:poll`, which have a bare form, each report endpoint shows only two forms, ending in `:admin` or `:master`. The table contains no write, update or delete scopes; every entry follows this pattern:

```
report:read:<resource>:admin
report:read:<resource>:master
```